A data engineer is building a reporting job with her organization's key, and every call to the Analytics API is refused. In Claude for Government, the **Analytics API** setting on the admin portal's **Config** page controls whether the Analytics API is available to an organization's keys. It is off by default. When it is off, requests from those keys are refused, and existing keys stay listed so they can be revoked. A key appearing in the list therefore does not mean it works, and her job needs the setting turned on.

Administrators should note a side effect in the other direction. Saving **Analytics API** as off for an organization can also exclude that organization from tenant usage keys, the keys tenant administrators create to read usage and estimated cost across organizations.